Writing complex data pre-processing pipelines is work that users can skip, according to the Claude marketplace listing for Meko, a data-persistence cloud platform for teams of AI agents and humans. The mechanism is a knowledge base that Meko hosts. Users put their documents into it by uploading them, and those documents become part of the shared context the platform stores.